After a week of testing a résumé-feedback tool, its developer notices dozens of identical agents in her account, one for every time she ran her script. The script calls `agents.create()` and then `sessions.create()` in the same block.

That pairing is the #1 anti-pattern in Claude Managed Agents, Anthropic's hosted agent service. An agent is a reusable, versioned config of model, tools, skills and system prompt, while a session is a single run. Leaving both calls together unguarded creates a new agent on every run.

The usual layout separates one-time setup from runtime code that loads a saved agent ID. If she wants a single Python script, she wraps creation in a guard:

```python
import os

if not os.getenv("AGENT_ID"):
    ...  # call agents.create() here and save the ID
```

Once `AGENT_ID` is set, later runs skip creation and only start sessions.